**Rotated encryption key, paused agents, older backup**

Imagine a self-hosted Claude Managed Agents deployment whose encryption key has been rotated since the last backup and whose paused agents must remain paused after that backup is restored. The server has to receive both keys before anything starts. Next come the servers alone, with no sandboxes, so that the pauses can be applied again. To get that order, you leave the usual backup restore procedure just before reaching its "Start the old server" step.